# How to send Claude for Government telemetry to your agency's collector

Claude for Government can export usage telemetry to an OpenTelemetry collector that your agency runs. Tenant administrators and organization owners configure the export on the **Config** page of the admin portal, and the settings below apply to all products.

1. **Enter the address.** Put the collector's base address in **Telemetry endpoint**, for example `https://otel-collector.example.gov:4318`. The field starts empty, and telemetry stays off while it is empty. Leave out paths, because each product appends its own.
2. **Check protocol and reachability.** The products send OTLP over HTTP rather than gRPC. Data travels straight from members' devices, so their networks need a route to the collector.
3. **Add the credential.** Enter it in **Telemetry headers**, for instance as an Authorization header holding the collector's token. No headers are set by default. Claude for Government does not deliver the `otlpHeadersHelper` or `otlpAuthMode` keys, so this setting is where the credential goes. Every member's app receives the headers, so pick a credential that can do nothing except send data to the collector.
4. **Label the records.** **Telemetry resource attributes**, unset by default, attaches labels such as an agency or environment name to every record, which shows the collector where a record originated. A list set for an organization or group takes the place of the inherited list, so repeat the attributes you want to keep.
5. **Allow the add-in.** For Claude for Microsoft 365, the collector also has to accept cross-origin requests from your Claude for Government host.

Every exported record identifies the member. After a member signs in and the app loads their Claude for Government configuration, that configuration is the only source of telemetry settings, and values set on the device are ignored. Confirm arrival at the collector, since Claude Desktop shows members no error when the collector refuses requests or is unreachable and simply keeps working.